Lucía prepares a monthly capacity summary for managers at a publishing house. They will not recognize strings of random characters, so she wants readable labels beside each family of Claude models.

The `anthropic_rate_limits` data source in the Anthropic Terraform provider (public beta) supplies one. `items.group.model_group` has a `display_name`, a human-readable name of the model group such as `Claude Sonnet 4.x`. It is the only group type with this attribute, since `batch`, `files`, `skills`, `token_count` and `web_search` have just an `id`.

```hcl
data "anthropic_rate_limits" "models" {
  group_type = "model_group"
}

output "labels" {
  value = [for item in data.anthropic_rate_limits.models.items : item.group.model_group.display_name]
}
```

The name is for display only and may change. Lucía prints it in the summary, and matches rows from month to month on the group's `id`, which never changes.